AES is a global energy company that uses Anthropic's Claude on Google Cloud to automate its internal safety audits. Anthropic's customer case study on AES lists the company as large and located in North America, names Claude Platform as the product in use, and names Google as the partner. The case study connects the audit automation to AES's mission of transforming the future of energy.